# How to open the Claude for Government portal and move between its views

The portal is where Claude for Government administrators manage access, seats, and usage, and where members check their own account.

**Step 1: Open the portal.** In a browser, enter your agency's Claude for Government address and add `/gateway` to the end:

```
<your agency's Claude for Government address>/gateway
```

**Step 2: Note where you land.** The first view depends on your role. If you own an organization (a group of users who share seats and policies), the organization admin view opens. If you are a member with no administrative role, your account view opens.

**Step 3: Know which views you can reach.** The portal has three:

- **Tenant** is for tenant administrators, the people who manage the agency's overall deployment.
- **Organization admin** is for organization owners and for tenant administrators.
- **Account** is for everyone.

**Step 4: Switch views from the footer.** The link for changing views is in the page footer.

**Step 5: Go to the tenant view, if you are a tenant administrator.** From the organization admin view, select the **Switch to tenant view** link in the footer.

**If you own an organization but cannot reach the tenant view:** tenant administrator status is separate from the role you hold inside an organization. Ownership gives you the organization admin view, while the tenant view is reserved for tenant administrators.